A `paths:` filter under the `pull_request` trigger makes a Claude Code Action workflow run only when specific files change. The solutions guide demonstrates it with three sample paths:

```yaml
on:
  pull_request:
    types: [opened, synchronize]
    paths:
      - "src/auth/**"
      - "src/api/**"
      - "config/security.yml"
```

The guide recommends the pattern for reviewing pull requests only when specific critical files change, and calls it useful for compliance or security reviews.